**The MCP Inspector's default bind address, `127.0.0.1`**

`127.0.0.1` is the address that the MCP Inspector binds by default. A second default goes with it: requests are accepted only from the loopback origins for the Inspector's port. The web client is a single-page app backed by a small Node server that owns the MCP connections, and that backend spawns processes on the machine. Both defaults should therefore be treated as security boundaries.